A developer of a fiction drafting tool has careful error handling around Claude's stream, yet writers report half-finished paragraphs while the error log stays empty. A streaming refusal fits that symptom. When a safety classifier stops a response in the Claude API, the stream closes in the normal way, and no error event is sent. Code that only listens for errors sees a clean finish.

The stop reason arrives only at the end, so nothing earlier in the stream states it. Events that the tool already received stay as they were, and the API can't take back text that is on screen. Clearing the paragraph is the app's job. With the Messages API, the developer should read `stop_reason` once the stream finishes, and when it's `"refusal"`, replace the displayed text with a message.